**Both cache counters are zero after `$.model.complete` in my Claude Code mod, but the model answered and nothing errored. I assumed a caching problem would throw. Wouldn't it?**

Not in these cases. When `usage.cache_creation_input_tokens` and `usage.cache_read_input_tokens` both stay at zero on calls that the model answered, nothing was cached. Check four causes:

* **The prefix is too short.** The Claude API doesn't cache a prefix under the model's minimum length, and it returns no error.
* **Prompt caching is disabled.** If a `DISABLE_PROMPT_CACHING` variable applies to the model, Claude Code removes the breakpoints and sends the text uncached.
* **A gateway strips `cache_control`.** It can remove that field, which marks the breakpoint, and still return success.
* **Another mod rewrites the start of the text.** Claude Code then sends the text without breakpoints.